After a failed inspection, a quality engineer can hand Claude four steps: recording the failure, searching earlier reports for the same problem, ranking probable causes and drafting the corrective action report. Procedures, supplier emails and exported reports can be brought into one job, because a Microsoft 365 connector lets Claude locate them in inboxes and shared folders. Anthropic provides this process and the connector in its Claude for Manufacturing plugin.